**Can a `workspace:developer` workflow create workspaces or edit its own rule?**

*Our GitHub Actions workflow runs the Anthropic Terraform provider through a federation rule with `oauth_scope = "workspace:developer"`. How far does that reach?*

It reaches resources inside the workspace and stops there. On the Claude API, a workflow that authenticates through such a Workload Identity Federation rule can't manage organization resources, such as workspaces, service accounts, federation issuers and federation rules. The rule that the workflow itself uses is one of them.

For organization resources, an organization admin can sign in at a terminal with `ant auth login --profile admin --scope org:admin` and apply. Automation needs a rule that grants `org:admin` and targets a service account whose `organization_role` is `admin`.